Exploring variants of a model requires knowing which dimensions drive its geometry, regenerating it with one set of values, measuring results such as mass, volume and bounding box, and storing each variant in a new document or named configuration so that it is never the base. Any CAD backend added to Claude for Manufacturing has to support those four needs. They are the surface that `parametric-check.md` and `variant-generation.md` assume, and `cad-adapter.md` lists them as the variant operations for `design-space-explore`.